A hold, in an async tool loop on the Claude Messages API, is the period in which the loop leaves a call to the `wait` tool unanswered until a background call finishes or a time limit passes. If the application accepts user input, a hold should end when the user sends a message. The same applies to the loop's other waiting period, after Claude ends its turn while a call runs. Anthropic's guidance under "Answer a wait call" and "Continue after Claude ends its turn" says what to send in each case.